Showing value quickly and building real expertise at the same time are the aims of the carefully chosen pilots that life sciences teams run once strategy, stakeholder alignment, and governance are in place. In the three-step AI adoption approach from Anthropic's Enterprise AI Transformation Guide for Life Sciences, this middle step is called "Launch a pilot."